**Q: A colleague told me the Anthropic Terraform provider can now manage workspaces on Google Cloud. Is that true, and did workspaces get anything else in that release?**

A: Your colleague is right. Version 0.4.0 of the provider, released on 2026-12-18, made four resource types and their data sources work with this setting:

```hcl
platform = "google_cloud"
```

The four types are `anthropic_workspace`, `anthropic_beta_workspace`, `anthropic_telemetry_destination` and `anthropic_beta_telemetry_destination`, so telemetry destinations are covered as well as workspaces. The same release also added `none` as a value of a Workspace's `safeguards_storage`, which is the value for zero data retention.